CrowdStrike Falcon Foundry, a plugin in the Claude marketplace, contains ten specialized skills. Together they cover the full lifecycle of a Falcon Foundry app, beginning with scaffolding and continuing through deployment and end-to-end testing. Each of the ten skills includes reference implementations drawn from CrowdStrike's open-source sample apps.